`mcp_probe` is a field in the response of the Claude API's beta `mcp_oauth_validate` endpoint, which tests a vault's MCP OAuth credential by probing its MCP server. The field, of type `BetaManagedAgentsMCPProbe` or null, holds details of the probe step that failed. Its `method` string names the failing MCP method, for example `initialize` or `tools/list`. The value is `null` in two cases: the probe succeeded, or there was no access token to test.